**The agent just wrote a new listener file. Do I register it somewhere, and when does it first fire?**

You don't register it by hand. In the email-agent demo (anthropics/claude-agent-sdk-demos, TypeScript), a listener is an event-driven script in `agent/custom_scripts/listeners/`, and the designed sequence after the agent writes one is:

1. The backend detects the new file through its file watcher.
2. `ListenersManager` loads the listener.
3. It is registered for its event, such as `email_received`.
4. On the next email sync, it is triggered with the event data and a context object.
5. The handler filters the email and calls context methods such as `notify` or `starEmail`.
6. The frontend receives the notification and displays it.

So an `email_received` listener first runs at the next sync. The manager skips files whose `config.enabled` is false.